An application built on Claude Opus 4.1 that gives Claude the text editor tool has three things to change before it runs on Claude Opus 5.6. The type `text_editor_20250124` has to go, the name `str_replace_editor` goes with it, and code relying on the `undo_edit` command must be deleted. Claude Opus 5.6 takes a single version of this tool, `text_editor_20250728`, declared in Python as follows:

```python
tools = [{"type": "text_editor_20250728", "name": "str_replace_based_edit_tool"}]
```